Forcing a tool call is no longer possible for an application that upgrades from Claude Opus 4.8 or Claude Opus 4.7 to Claude Opus 5.6; the way to get one is to ask for it in the prompt. The same Messages API application will also see thinking active at all times and a reduced default effort, among other differences. On the billing side, each token costs less on Claude Opus 5.6 than on Claude Opus 4.7 or 4.8.